**Is a successful call always a complete answer?**

*No exception thrown, text returned. I've always treated that as done. Safe?*

Not by itself. Read `stop_reason` on the Claude API response to see how generation ended. `end_turn` means Claude finished its response naturally. `stop_sequence` means it reached a custom stop sequence. `max_tokens` means it ran into the token limit set on the request, and the remedy is to raise `max_tokens` or use streaming.

```typescript
if (response.stop_reason === "max_tokens") {
  console.warn("Hit the token limit: raise max_tokens or use streaming");
}
```

That TypeScript check flags replies that were ended by the limit. Other values exist too: `tool_use`, `pause_turn`, `refusal` and `schema_enforcement_failed`.